**Q: I remember only Fable 5 and Mythos 5 being relevant here. Are the newer point versions covered by Anthropic's pattern for retrying refused batch requests?**

They are. Six Claude Fable and Claude Mythos model IDs are listed as supported, three per family.

- Claude Fable: `claude-fable-5`, `claude-fable-5-1`, `claude-fable-5-2`
- Claude Mythos: `claude-mythos-5`, `claude-mythos-5-1`, `claude-mythos-5-2`

The pattern applies to batch processing on Claude Platform. After a batch ends, you look for results that are `succeeded` with the stop reason `refusal`, recover each original prompt by its `custom_id`, and send the requests to another model. Several Opus, Sonnet and Haiku models are listed as supported too.